By default, users of Claude Desktop on 3P can't put a usage tag (the beta cost-tracking label) on a chat, session, or scheduled task outside a project. An administrator changes that per tag by choosing `optional` or `required` in place of the default `off`, which takes effect in Claude Desktop 19.28495.1 or later. The field of the `usageTags` entry that takes these three values is `chatsAndSessions`:

```json
{"name": "client", "chatsAndSessions": "required"}
```